The "Reset for free" button uses a Claude limit reset, an offer given occasionally to eligible plans that restores usage. It appears in two places: the Limit resets section of Settings > Usage, and the message displayed when a usage limit is reached. Claude Code in the terminal or IDE doesn't currently have the button, so it has to be clicked in a browser, Claude Desktop or the mobile apps.